Figures 5-8 of the S&P Global earnings-preview-single skill's report cover stock price and competitors:

- Figure 5: a 1-year price line with vertical annotation lines at earnings dates, labeled with the quarter and 1-day post-earnings move.
- Figure 6: performance versus competitors indexed to 100, with the subject company as a thick solid line and competitors as thinner dashed lines.
- Figure 7: LTM P/E versus competitors as horizontal bars, with the subject highlighted in navy.
- Figure 8: a competitor table with Ticker, Company, Mkt Cap, LTM P/E, NTM P/E, YTD % and 1-Yr %.